Restricting where search results originate does nothing to filter the words an agent sends in the query. On Claude Managed Agents (beta), an agent working with data that should stay out of queries therefore needs `always_ask` on `web_search`, whatever its `allowed_domains` list holds. Without such data, `always_allow` is the recommendation. Fetching carries its own exposure, since the requested URL can deliver data to the destination site, and the policy recommended for `web_fetch` is `auto`, where the server evaluates each call.